Two kinds of eval gap are treated differently before subagents are merged, folded or turned into tools. A production chain of agents with no task blocks the change outright: `scripts/chain_coverage.py` checks for the task, and reading it confirms that it grades the chain's end. A missing task for another expected break (a lost rule, a shortcut, a wrong pick, an unwanted write) is for the person to decide. Claude recommends adding it first. If they go ahead anyway, `change.md` records the gap and the check-in says the result is silent on that break. Both rules are in Anthropic's `single-agent-loop` skill, in single-agent-loop-kit.